# Test plan for a client of Claude Managed Agents sessions

These cases exercise the part of an application that sends events to a session and receives its output.

**1. Drop the stream, then reconnect.** The server-sent events (SSE) stream at `GET /v1/sessions/{id}/events/stream` is the main real-time channel, and it replays nothing. Pass: on the first connection and on each later one, the client opens the stream, fetches `GET /v1/sessions/{id}/events`, discards duplicates by event ID and continues after that.

**2. Drop the stream with a tool call pending.** Cut the connection while an `agent.tool_use`, `agent.mcp_tool_use` or `agent.custom_tool_use` awaits an answer. Pass: the client finds the call in the fetched history and replies with `user.tool_confirmation` (for `evaluated_permission` of `ask`) or `user.custom_tool_result` (for a custom tool). Fail: the session idles and stays deadlocked.

**3. Send three messages back to back.** On a `running` or `idle` session, events queue and are processed in order. Pass: the client does not hold the second message until the first is answered.

**4. Send a message at the wrong moment.** With `stop_reason: requires_action`, only settle events are accepted. Pass: the client handles the 400 that a `user.message` gets. A session with async tools is exempt from that 400.

**5. Feed bytes slowly (raw HTTP in Python).** `requests` `timeout=(c, r)` and `httpx.Timeout(n)` apply per chunk and restart with every byte, so they may never fire. Pass: the polling loop compares `time.monotonic()` with its deadline and exits explicitly. The SDK's `sessions.events.stream()` and `sessions.events.list()` are preferable to hand-rolled HTTP.